The Individual Contributor License Agreement (CLA) v2.2 for claude-code-playground states that Anthropic, PBC must have a signed CLA on file from each contributor. The stated reason is to clarify the intellectual property license granted with contributions from any person or entity. According to its own text, the agreement protects the contributor as well as the Company and its users, and it "does not change your rights to use your own Contributions for any other purpose."